Workspace spend limits on Claude Platform serve as the final backstop for a whole workspace's spending. They cap damage and leave the cost of each task where it was. One exception matters: on the Default Workspace, the limit can miss some usage, with Managed Agents sessions as an example. Usage of that kind is covered by the organization's spend limit instead.